**Q: A teammate says every product that uses the Claude API now has to register an OAuth app first. True?**

No. When your product calls Claude with your own organization's credentials, regular Claude API authentication is all you need, and no OAuth app is involved.

An OAuth app belongs to Claude Platform OAuth, a beta service in which other people approve something with their Claude account. You register one if you want users to sign up and log in with their Claude account (Signing in with Claude), or if you want customers to pay for their Claude usage through their own Claude organization (Linked billing). If neither is on your roadmap, skip the registration.